# Planning case: putting a retired EFS bucket back into service

A platform team on Claude Platform has an Amazon S3 bucket that served as customer-owned storage for Enterprise Frontier Safeguards (EFS, in beta). It shows as **Draining**: a workspace used it, and none does now. The team is eligible to delete its storage destination and has already waited for `slab/` and `media/` to empty. They hope the bucket can serve as customer-owned storage again later.

**The sequence.** The storage destination goes first, Anthropic's access goes second, and the bucket can be deleted after that if the team chooses. Reversing the first two is a mistake, since Anthropic looks in the bucket before the delete finishes. Either the Claude Console or the Admin API works, and the API route needs more than one call.

**The Console step.** On the Data retention page, under **Storage destinations**, an engineer opens the row's menu and selects **Delete**. A refusal would come with a message explaining why. A row still listed after a few minutes calls for **Finish deleting** in the same menu, and one still listed after an hour calls for the Anthropic account team. Access is removed only when the row has gone.

**What is still inside.** The delete removes nothing from the bucket. Transcripts, Safety Cases, and the team's responses may remain, readable by anyone with access to the bucket and its key. Anthropic's transcripts and review roles can permanently delete Transcripts, Safety Cases, summaries, and Safety Notices, but they can't do so for the team's responses.

**Condition for reuse.** The team empties the bucket, earlier file versions included, before anyone uses it for customer-owned storage again.